# Using, Testing or Publishing: A Comparison for the Claude Code Dev Container Feature

Anthropic's anthropics/devcontainer-features repository on GitHub includes a Dev Container Feature that installs the Claude Code CLI. Its README describes three things a person can do with that feature, and each one is done in a different way.

| Goal | Where it is done | Key identifier |
|---|---|---|
| Use the feature in a devcontainer | The `devcontainer.json` file | `ghcr.io/anthropics/devcontainer-features/claude-code:1.0` |
| Test the feature | The dev container CLI | `-f claude-code` |
| Publish the feature | The dev container CLI | `-n anthropics/devcontainer-features` |

## Using the feature

Adopting the feature is a configuration edit. This entry goes into `devcontainer.json`:

```json
"features": {
    "ghcr.io/anthropics/devcontainer-features/claude-code:1.0": {}
}
```

## Testing and publishing the feature

The other two goals are shell commands run with the dev container CLI (github.com/devcontainers/cli), the tool that can build and test the feature. The README shows both commands together:

```bash
# Test the feature
devcontainer features test -f claude-code .

# Publish the feature
devcontainer feature publish -n anthropics/devcontainer-features .
```

Someone who only wants the Claude Code CLI inside a devcontainer needs the JSON entry. Someone checking the feature runs the first command, and the second is the one the README gives for publishing it.